Jonas built an internal dashboard that consumes Claude Code's SDK message stream. His script reports "config reloaded" each time a settings file is rewritten. A teammate working in the terminal sees the note flash by, yet the dashboard never shows it, and Jonas suspects a bug in his parser.

His parser is fine. The script is a FileChanged hook, the Claude Code hook that runs when a watched file changes on disk, and it reports through the `systemMessage` field of its JSON output. For this event, Claude Code displays `systemMessage` as a brief terminal notification in interactive sessions. The message is not delivered to the SDK message stream, so an SDK client has nothing to read.

Jonas can keep `systemMessage` for people at the terminal, but his dashboard can't rely on it to learn about file changes.